**Which sessions Claude sees when working across sessions in Claude Desktop**

Working across sessions, where Claude lists, reads, and messages your other Code tab sessions in Claude Desktop, reaches only sessions the desktop app runs itself: local, SSH, and WSL. Cloud sessions are out of view, as are sessions started from the terminal CLI or the VS Code extension, even in worktrees of the same project. Cross-session messaging is a separate feature that lets Claude message your other Claude Code sessions, terminal sessions included.